**My agent needs a key for a third-party service. Where does it go in Claude Managed Agents, and can I restrict where it gets used?**

Keep the key in a vault, which is where Claude Managed Agents (beta) credentials belong. Each environment variable credential has two settings you should tighten:

- **`injection_location`**: set it to request headers only. The Java and PHP SDKs spell it `injectionLocation`, and C# and Go spell it `InjectionLocation`.
- **`networking`**: set it to `limited` and list only the hosts the key is for. In C# and Go the field is `Networking`.

For example, a key issued for one vendor's API should list that vendor's host and no others. Environment variable credentials are not available with self-hosted sandboxes.